`alwaysLoad` is an option in Claude Code's MCP server config, added in version 2.1.121. When it is `true`, all tools from that server skip tool-search deferral and are always available. The release included a second MCP change: servers that hit a transient error during startup now auto-retry up to 3 times instead of staying disconnected.

```json
"alwaysLoad": true
```